**Reusing the same Claude Code extensions in several projects**

A developer who has built custom capabilities for Claude Code often wants them in more than one project, including agents written in code. The unit for that kind of sharing is the plugin. With the Claude Agent SDK, a TypeScript or Python program names a folder on the local file system, and the SDK loads the plugin stored there so that the agent session gains what it provides.